At a software company, the research group and the customer support group each run their own Claude Console organization, and everyone uses the same email domain. Wei, a new researcher, worries that signing up will drop him into the wrong one.

Organization discovery, the Console feature for finding and joining an organization with a business email address, leaves the choice to him. If multiple organizations share an email domain and are all discoverable, the person signing up sees all of them and picks which one to join. Wei signs up with his work address and selects the research group's organization.

For this to work, an Admin of that organization must have toggled Discoverable on for the domain on the Security page, and the organization can't have single sign-on (SSO) enabled.